An events planner named Luis wants to draft supplier emails and brainstorm a conference agenda with the Claude account that his company provides. Before starting, he wonders whether his employer has house rules about what the account is for. So far he has been guessing from what colleagues do.

Luis is a member of a Claude for Work plan, the term for an organization's Team or Enterprise plan. An organization may have its own internal policies on how its Claude for Work plan is used.

The person to ask is the Primary Owner, whom the organization designates to manage members' Work accounts and the associated data. Luis should go to his company's Primary Owner for guidance on whether such policies exist and what they say.